After running the tool Claude asked for, an application has to decide how much of Claude's last reply goes into the follow-up Messages API request. The answer is all of it. The reply is sent back unchanged as the assistant message, thinking blocks included, and the tool result follows in a user message. This holds for each response in the loop. It is the rule for interleaved thinking, the feature through which supported models such as Claude Sonnet 5.6 reason between one tool call and the next.